The `id` field is not a reliable key for matching copies of a client response in a Claude Managed Agents (beta) multiagent session. A `user.tool_confirmation` or `user.custom_tool_result` event can show up on the primary thread, which is the session-level event stream, and also on the subagent's own thread, with a different `id` in each place. Match the two by comparing `type` together with `tool_use_id`, or together with `custom_tool_use_id` for a custom tool result.